**Q: I assume the initiating-coverage skill wants cautious language, lots of "might" and "could", since it's forecasting. Correct?**

No. The Task 5 (Report Assembly) reference for the initiating-coverage skill in Anthropic's anthropics/financial-services repository asks for precision and says to avoid "might", "could" and "possibly". That is one of seven professional writing standards for the equity research report. The other six are to front-load the most important information, be data-driven by leading with numbers and metrics, be specific with concrete examples instead of generic statements, be objective by presenting facts and acknowledging risks, be confident by stating views clearly with supporting evidence, and use active voice, as in "We estimate revenue will reach $500M".